If every tool call in a Claude API response went to a server tool such as web fetch, which the API runs itself, you will normally find the result blocks already there, and you have no `tool_result` blocks to write. One case does call for another request: a server-only turn that was suspended. Send that response back without changes. A response whose `stop_reason` is `pause_turn` is an example of this suspended state.